**Worked example: talking through a Claude Code session**

Priya, a developer on the Max plan, wants to direct a refactor by voice. Claude Code provides voice calls for this. They are in beta on Pro, Max, Ultra and Team plans and run on the web, in Claude Desktop and on Claude Mobile (iOS and Android).

At her desk she opens a Claude Code session at claude.ai/code; Claude Desktop would work equally well. She clicks "Talk to Claude" in the prompt box and says, "Rename the billing helpers and update the tests." Claude answers aloud and forwards the request to the session. When a plan approval and then a permission prompt come up, they appear on screen, and she answers them there. Once finished, she clicks "End call."

Later she continues from her phone. In Claude Mobile she opens a cloud session and looks for the voice mode icon, a sound wave symbol. It is missing, so she updates the app. She then taps the icon, talks, and taps the X to hang up.

That afternoon she moves to Claude Cowork and hopes to keep conversing aloud. Cowork supports dictation, which turns speech into typed text, but it has no voice mode. A conversation in the new Claude experience is different: voice mode, where Claude speaks back, works in any of them, including those in which Claude is busy with a task.